To place several users in one Zoom Video SDK session, a server gives each of their JWTs an identical topic string. Two tokens that both name `"room-123"`, for instance, lead their holders into the same session, and the developer is free to pick any string. The claim that carries this session name is `tpc`, as described in the Video SDK authorization reference of the Zoom plugin for Claude.